A pull request comment is the destination for the notebook and script reviews that Claude writes in the anthropics/claude-cookbooks repository. Claude is told to post with the command below, where `$PR_NUMBER` identifies the pull request and the review text follows `--body`:

```bash
gh pr comment $PR_NUMBER --body "your review"
```

The requirement appears as the last line of `.claude/commands/notebook-review.md`, the file that defines the `notebook-review` command.